A product manager in a hurry asks whether the assistant setting up her Minecraft workshop can simply agree to the game's license terms for her. In Agent Battle, the Claude Managed Agents workshop in the anthropics/cwc-workshops repository, the `/cwc-setup` command rules that out.

Setup requires the environment variable `MINECRAFT_EULA` to hold the value `accept`. Claude's instructions are to show the participant the End User License Agreement at https://www.minecraft.net/eula and ask whether they agree. Claude must not set the variable on their behalf or assume agreement, because the user has to accept the EULA affirmatively. If the product manager agrees after reading it, she runs this line herself:

```bash
export MINECRAFT_EULA=accept
```

Until that variable and `PARTICIPANT` are both set, the command tells Claude not to proceed.